**Keeping supports and writing room next to each task**

Students need space to answer wherever a worksheet asks them something, and a scaffold needs to sit beside the task it supports. The `k12-lesson-differentiation` skill handles the first by placing a writing-space block after each task, the exit ticket, Reflect, If you finish early and any tier-only extension; that block type is `workspace`. It handles the second by giving tasks separate keys in the `shared` block of `differentiation.json` and pulling them singly, so that `{"type": "from_shared", "key": "t1", "label": "1"}` produces Task 1 as a numbered item.